**We run SonarQube Community Build. Does the SonarQube plugin for Claude require Cloud?**

The plugin itself does not. SonarSource's SonarQube plugin, listed in the Claude plugin marketplace, requires a SonarQube instance, and that instance can be SonarQube Server, SonarQube Cloud or SonarQube Community Build. Your Community Build meets that prerequisite.

One feature has a stricter requirement. Agentic Analysis, which runs SonarQube analysis automatically after each file edit, requires SonarQube Cloud, and those features have to be enabled in your organization's admin settings. A Community Build or Server instance therefore satisfies the plugin's basic prerequisite but not the one for Agentic Analysis, and a Cloud organization still needs the admin settings turned on.